**Who can move a Claude organization to a new IdP**

Replacing the identity provider (IdP) behind an existing single sign-on setup is restricted by role, and the role depends on the product. The person doing it for a Claude Console organization must be an Admin. For an organization on a Claude Team or Enterprise plan, that person must be an Owner or Primary Owner. One exception applies: under Centralized Management, identity providers are handled at admin.claude.com by the parent organization's Owners and Admins.